A seller who wants to see what has lately changed at a target account, or among the people who work in it, can retrieve those change signals through Claude while staying in the same workspace. Ranked next-best-action recommendations and the user's buying-group map arrive the same way. The product that supplies this data is Revealed, whose listing in the Claude marketplace says these capabilities come from connecting it to Claude.